`status` is a field of the `BetaOrganizationInvite` object, which the Claude API returns from the beta Create Invite endpoint (`POST /v1/organizations/invites`). It reports the state of the invite and takes one of four string values: `"accepted"`, `"deleted"`, `"expired"`, or `"pending"`. A response fragment for a pending invite looks like this:

```json
{
  "status": "pending",
  "type": "invite"
}
```